`docker volume prune --all` destroys working data in a Docker Compose deployment of self-hosted Claude Managed Agents. Each session stores its files in its own `/workspace` volume, and its sandbox stops while the session is idle. Run on the Docker host, the command deletes the files of live sessions that are between turns. Never run it there:

```bash
# Never run this on the Docker host
docker volume prune --all
```